Copying Anthropic's `MyBrowser` driver isn't enough to get Claude a working browser, because the part that controls the browser is left to you. A custom driver for the beta browser toolset (Python and TypeScript SDKs) relies on your own wrapper around an automation library such as Playwright. The sample URL policy, which screens addresses for `navigate`, is an illustration too. In the example's code, your wrapper appears under the name `backend`:

```python
page = self.backend.goto(input.url, input.tab_id)
return BetaBrowserNavigateResult(url=page.url, status=page.status, title=page.title)
```